Consecutive same-role messages are valid input to the Claude Messages API. When neighboring entries in `messages` have an identical `role`, the API combines them into a single turn. In the Anthropic Python SDK request below, the two `user` entries become one user turn. The first message of the list must still have the role `user`.

```python
import anthropic

client = anthropic.Anthropic()
response = client.messages.create(
    model="claude-opus-5-6",
    max_tokens=1024,
    messages=[
        {"role": "user", "content": "Here is my draft: The meeting moved to noon."},
        {"role": "user", "content": "Make it sound friendlier."},
    ],
)
```